Mei's volunteer-coordination app behaves unpredictably during Zoom calls. On some runs a handler fires more than once for one event, and on others it never fires. She cannot reproduce a pattern in her React Native build.

The Zoom plugin for Claude addresses this in the fast decision tree of its Meeting SDK React Native preflight runbook, a short map from symptoms to causes:

```
Random event behavior -> listeners attached multiple times or detached too early.
```

So Mei has two things to trace: each place where a listener is attached, to see whether it happens repeatedly, and each place where one is detached, to see whether it happens prematurely. The same runbook gives her reference points. Event handlers are registered when the SDK is initialized, and listeners and subscriptions are removed during component or app teardown.